**Rejected request, unchanged history**

A harness replays its transcript faithfully, inserts an instruction right after an assistant turn that closes with plain text, and gets a 400 from the Claude API. Hunting for an edited earlier turn would be wasted effort, since this is not a binding failure of preserved thinking (the match between `thinking` blocks and the conversation before them). The cause is the slot. Only two predecessors are legal for a `role: "system"` message in mid-conversation: a user message, or an assistant message whose final part is a server-tool result.